**Most of our requests are routine, but every so often a strange one shows up that a basic agent can't manage. How do we cover those without paying for a big team of agents on everything?**

The matching design in Anthropic's Building Effective AI Agents guide is a hybrid pattern called "single agents with multi-agent escalation." Simple agents handle the routine tasks. When one of them encounters an edge case, it automatically triggers a sophisticated multi-agent system. According to the guide, this arrangement optimizes costs while maintaining capability for complex scenarios. The same guide says that multi-agent systems use roughly 10-15x more tokens than single agents, and under this pattern routine tasks stay with the simple agents.